# Four questions PHP developers ask about Claude streams

The answers below apply to streaming the Claude API with the Anthropic PHP SDK. Several involve `MessageAccumulator`, the SDK helper that takes stream events and assembles them into one message.

**Which SDK version accepts `createStream(model: ..., maxTokens: ...)`?**
Version 0.5.0 or later. Releases up to and including v0.4.0 took a single `$params` array, and passing named parameters to them throws `Unknown named parameter $model`. Running `composer require "anthropic-ai/sdk"` upgrades the package.

**The `foreach` loop finished. Does that mean the whole response arrived?**
Not necessarily, because a stream can end early. `isComplete()` on the accumulator returns false in that case, so the test belongs ahead of `message()`:

```php
if (!$accumulator->isComplete()) {
    throw new RuntimeException('The stream ended early');
}
$message = $accumulator->message();
```

**Can an interface display a tool's input while Claude is still producing it?**
Yes. When an event's delta (the piece of content it carries) is an `InputJSONDelta`, the fragment is in `$event->delta->partialJSON`. The spelling matters: `JSON` is written in capitals. On `->beta->messages` the delta class is the `Beta`-prefixed one from `Anthropic\Beta\Messages`.

**Why is `parsedOutput()` returning `null` after streaming?**
That is its value on any message that `MessageAccumulator` built. To obtain a `StructuredOutputModel`, such as a `Person` class, decode the text block and build the object from the resulting array:

```php
$person = Person::fromArray(json_decode($block->text, true));
```

Here `$block` is the text block of the accumulated message, and the `true` argument makes `json_decode` return the array that `fromArray` is given.